An edit link to a new visualization in the user's own Flourish account is what comes back at the end of this workflow. To get there, the user supplies Claude with data and explains which insight should stand out or which story the chart should tell. Picking a suitable template, preparing the data and creating the chart happen in between. That sequence is how the Claude marketplace listing describes the Flourish Connector.